**The `worker` container**

`worker` is the container in a self-hosted Claude Managed Agents sandbox pod that runs the session's worker command:

```sh
ant beta:worker run
```

It runs this for one session only, on a `/workspace` volume, as another user. It holds neither of the credentials that identify a pod to the dispatcher: the Kubernetes service-account token or the nonce (a random value made for one sandbox). Once the worker exits, the dispatcher (`cma-dispatcher`) deletes the sandbox if the session is over; if the session is not over, it suspends the sandbox.